**Infra told me "use InvokeModel." What does that mean in Ruby?**

*First week on the team. The ticket says our Claude calls go through Amazon Bedrock with `InvokeModel`. I see two Bedrock classes in the `anthropic` gem and have no idea how they differ.*

The deciding factor is the Bedrock endpoint. `InvokeModel` is the API on the `bedrock-runtime` endpoint, and the Anthropic Ruby SDK class for it is `Anthropic::BedrockClient`, which requires the `aws-sdk-bedrockruntime` gem. The other class, `Anthropic::BedrockMantleClient`, is for the `bedrock-mantle` endpoint and requires `aws-sdk-core`. Your ticket points to `Anthropic::BedrockClient`. If a later project names `bedrock-mantle`, pick the Mantle class for that one.